# How to Turn a Personal Claude Code Setup into a Team Setup

These steps suit a developer who has tuned Claude Code locally and wants colleagues to share the result.

1. **See what is available.** Run `/help` in a session. Some capabilities are off by default and may be disabled by organization policy.

2. **Capture repeated workflows.** Automation in Claude Code revolves around two directories, `.claude/skills/` and `.claude/agents/`, plus the `--agent` flag. To build a skill, add a `SKILL.md` file under `.claude/skills/<name>/`.

3. **Review permissions.** Three tools matter most here: the `/permissions` command, auto mode, and `/sandbox`. Sandboxing is among the capabilities that start off disabled. If `/sandbox` returns "not available," an administrator has probably not enabled it for the workspace.

4. **Decide which lifecycle events deserve a hook.** Hooks tie into events in Claude Code's lifecycle. Four key events to consider are `PostToolUse`, `Stop`, `PostCompact` and `PermissionRequest`.

5. **Commit the settings file.** The Claude Code team recommends checking `settings.json` into git whenever you customize, so the rest of the team gains the same configuration. The file can also carry a reference to a plugin marketplace, which is then added automatically for every developer.

6. **Confirm details before circulating instructions.** Claude Code ships frequently, so check version-specific behavior at code.claude.com/docs before sending internal guidance to colleagues.